Planning an outcome in Claude Managed Agents means accounting for one limit: grading happens without the web tools. An agent may have searched for pages and fetched URLs during the session, but that tool access is not present when its work is graded. Do not count on a grading step that searches or fetches through those tools, because the outcome grader has no `web_fetch` and no `web_search`.